A unit test at a meal-kit company insists that every verb in an Anthropic attestation record yields its own numeric code. It fails on two verbs, and the developer suspects a typo in the lookup table.

The table is correct. For `org_security_control_attestation_updated`, a Security posture activity in the Compliance API, the OCSF 1.6.0 mapping sends both `changed` and `renewed` to `activity_id` `3` (Update) and `type_uid` `300403`. OCSF is the Open Cybersecurity Schema Framework, an open schema for security events.

Since two `action` values share one `activity_id`, the mapping also copies `action` unchanged to `unmapped.action`, which is where the two can be told apart:

```json
{ "activity_id": 3, "type_uid": 300403, "unmapped": { "action": "renewed" } }
```

The test should expect the shared code and assert on `unmapped.action` for the difference.